**Q: My team wants a score chart, and the `report.html` from our Claude hillclimb run doesn't have one. Can I just overwrite it with my own version?**

Leave `report.html` alone. In a hillclimb (an eval loop that tries variants round by round to raise a score), that file comes from the report builder and stays the deliverable. Your chart belongs on a separate page: a single static, self-contained `.html` file with a name of its own, anything except `report.html`. Save it in the flow directory, for example `.claude/hillclimb/<flow>/`, and keep the script that generates it right next to it. If you are making an inputs review page before the flow directory exists, create the directory. Link to `report.html` for everything your page doesn't cover.